**`context_window`, `inference_geo`, `model` and `speed`**

These four fields of `GET /v1/organizations/analytics/user_cost_report` (legacy, Claude Enterprise) are null unless their dimension is in `group_by[]`. `context_window` is the pricing tier, `0-200k` or `200k-1M`; `inference_geo` is `global` or `us`; `model` is a name such as `claude-opus-5-5`; `speed` is `fast` or `standard`. Grouped rows can still be null: `context_window` and `model` for code execution, `model` for some flat fees, and `inference_geo` where the region is unset, which `inference_geos[]=not_available` matches.

```bash
curl -G https://api.anthropic.com/v1/organizations/analytics/user_cost_report \
    -H 'anthropic-version: 2026-10-21' \
    -H "Authorization: Bearer $ANTHROPIC_API_KEY" \
    -d 'starting_at=2026-09-01T00:00:00Z' \
    -d 'group_by[]=model' \
    -d 'group_by[]=speed'
```